One analyst session per ticker, run by the server with bounded concurrency in `src/lib/analysis.ts`, is how The Research Desk workshop app fans out its work. The trigger is a call to `dispatch_analysts`, a custom tool belonging to the head of research agent, handled through the Claude Managed Agents `requires_action` mechanism. The component that watches the head's session server-side and fulfils those calls is the orchestrator, found at `src/lib/orchestrator.ts`.